# How to list, switch, close and detach matters in the product-legal plugin

Anthropic's claude-for-legal repository includes a product-legal plugin whose matter-workspace skill keeps one client's or engagement's context separate from every other. Each matter has a folder under `matters/`, named by a slug (a lowercase, hyphenated identifier such as `zenith-renewal`). The `Active matter:` line in the practice-level CLAUDE.md records which matter is current. Workspaces are off by default, so these commands apply only where they have been enabled.

**To see your matters**, run `/product-legal:matter-workspace list`. The skill tells Claude to enumerate `matters/*/matter.md`, take the status from each file's front-matter or first few lines, and print this table:

```
| Slug | Client | Matter type | Status | Opened | Active |
|---|---|---|---|---|---|
```

A `*` marks the active matter. If anything exists in `_archived/*`, it is shown under its own "Archived" heading.

**To change matters**, run `/product-legal:matter-workspace switch <slug>`. Claude is instructed to check that `matters/<slug>/matter.md` exists and, if it doesn't, to offer `/product-legal:matter-workspace new <slug>`. Otherwise it edits the line to read `Active matter: <slug>` and shows the matter.md summary so you can confirm you are on the right matter.

**To finish a matter**, run `/product-legal:matter-workspace close <slug>`. The steps are to confirm the folder exists, append a "Closed" entry with today's date to `matters/<slug>/history.md`, and move `matters/<slug>/` to `matters/_archived/<slug>/`. When the closed matter was the active one, `Active matter:` becomes `none — practice-level context only`.

**To step away from all matters without closing one**, run `/product-legal:matter-workspace none`. Claude is told to set `Active matter:` to `none — practice-level context only` and to confirm with you.